**Testing the hardest part of an ELA standard at the end of a lesson**

One item, aimed at the most difficult inference or application a standard demands, closes each English language arts lesson built with Anthropic's `k12-lesson-plan-creation` skill (repository anthropics/k12-teacher-skills). Nothing in the Lesson Sequence comes after it, because it is the final phase. The skill's ELA reference calls this item the exit ticket, and the lesson plan brings it in from the `shared` content of `lesson.json` by placing this reference beneath the phase's header:

```
from_shared:exit_ticket
```